The `/claim-chart` skill in Anthropic's claude-for-legal repository supports mapping affirmative defenses in civil mode, not only causes of action. Its open-ended list names statute of limitations, laches, estoppel, waiver, unclean hands, release, accord and satisfaction, failure to mitigate, comparative fault, contributory negligence and assumption of risk. Defenses have their own elements, which the defendant must prove or, for some defenses, the plaintiff must negate once they are raised.